**I've got a JSON schema from an OpenAPI spec and I'm calling Claude from Go. Can I hand it over as an ordinary map?**

Yes. The Claude Go SDK accepts a `map[string]any` as the schema for structured outputs, the feature that makes Claude's response follow a JSON schema. In the `anthropic.MessageNewParams` you give to `client.Messages.New`, set `OutputConfig` to an `anthropic.OutputConfigParam`, its `Format` to an `anthropic.JSONOutputFormatParam`, and put the map in `Schema`. Clean up the OpenAPI schema beforehand: drop keywords outside JSON Schema such as `nullable`, remove unsupported features (they return a 400 error), and set `additionalProperties` to `false` on each object.

```go
client := anthropic.NewClient()

message, _ := client.Messages.New(context.TODO(), anthropic.MessageNewParams{
	Model:     anthropic.ModelClaudeOpus5_6,
	MaxTokens: 1024,
	Messages: []anthropic.MessageParam{
		anthropic.NewUserMessage(anthropic.NewTextBlock(
			"Extract the contact: John Smith (john@example.com)",
		)),
	},
	OutputConfig: anthropic.OutputConfigParam{
		Format: anthropic.JSONOutputFormatParam{
			Schema: map[string]any{
				"type": "object",
				"properties": map[string]any{
					"name":  map[string]string{"type": "string"},
					"email": map[string]string{"type": "string"},
				},
				"required":             []string{"name", "email"},
				"additionalProperties": false,
			},
		},
	},
})
```